**Is there anything in the Claude marketplace for working with Redocly?**

Yes. The Claude marketplace on claude.com lists a plugin named Redocly, described as a way to "Write, lint and document APIs with Redocly." It brings two kinds of help. The first is a set of skills, which give Claude instructions for particular jobs, covering Redocly CLI (Redocly's command-line tool), lint rules and Redocly docs projects. The second is live search across the Redocly documentation, which runs through the Redocly MCP server. A user who is writing API docs or enforcing conventions on an API description gets both from this one plugin.